**Can Claude publish a Copy Any Design site by itself, and where does it go live?**

Claude can do the publishing, but according to WeInc's listing it needs your approval first: "Nothing goes public without your yes." With WeInc's Copy Any Design plugin, Claude is able to publish the site to a free weinc.app address, and it can also connect a domain of your own. The two options are priced differently. Publishing on the weinc.app address is free, while using your own domain is part of a paid WeInc plan. A preview link comes back in the chat, so you can look at the site before saying yes.